**Optional headers of the Claude API Delete File endpoint**

`anthropic-version`, `anthropic-beta` and `anthropic-workspace-id` are the three headers defined for Delete File (`DELETE /v1/files/{file_id}`), an endpoint in the Claude API's beta reference. Each one is marked optional. Their types are:

- `anthropic-version`: a string
- `anthropic-beta`: an array of AnthropicBeta values
- `anthropic-workspace-id`: a string

A version header is written in curl like this:

```bash
-H 'anthropic-version: 2026-10-21'
```